Live event data with no CSV export and no manual API wiring is what one Claude marketplace listing promises for RainFocus-powered events. The data in question covers on-site check-in status, room and session capacity, booth and exhibitor records, room assignments, session schedules, speakers, and attendees. The claim belongs to the listing for the RainFocus connector, which lets Claude look up, check, and review these items.